The test tool call for a Claude Enterprise MCP tunnel is a request that a member makes in claude.ai. Having signed in to the tunnel's custom connector with **Connect**, the member asks Claude to use any one of that connector's tools. This call is the traffic the engineer later searches for in the log of `mcp-proxy`, the stack's proxy, to learn what the MCP server returned.